Sandboxed commands in a Claude Agent SDK session may remain restricted by the user's `~/.claude/settings.json` after `"user"` has been dropped from `settingSources` in TypeScript or `setting_sources` in Python. While the command sandbox is running, Claude Code still honors two kinds of entries from that file, solely to narrow access: the `sandbox.credentials` `deny` entries and the `credentials.files` `mask` entries. Deleting those entries from the file is what lifts the restrictions.